Invoices and conversations on the Monk Finance Platform are covered by a group of four tools available to AI assistants: `get_invoice`, `list_invoices`, `get_invoice_conversation` and `list_ar_conversations`. The group holds two `get_` tools and two `list_` tools. These four are part of the ten-tool set named for the Monk MCP server on its Claude marketplace page.